**Asking a server which skills it offers**

Diego, a QA engineer, is writing a raw JSON-RPC smoke test for a colleague's Model Context Protocol (MCP) server. He needs to ask the server which workflow guides it provides and to know which part of the reply to assert on.

The `skills/list` method of the MCP Skills Extension (SEP-2640, created 2026-04-23) does this. A skill is a directory with a `SKILL.md` of instructions for an agent. The request is:

```json
{"jsonrpc": "2.0", "id": 4, "method": "skills/list", "params": {}}
```

The proposal's example `result` has this shape, with entries filling the array:

```json
{"resultType": "complete", "skills": [...]}
```

The `skills` field is the required array of skill entries, so Diego's test should fail when it is missing. The test should still pass on an empty array, which is permitted. SEP-2640 is a Final, historical record, and the current MCP specification covers anything changed since.